**My request came back with `stop_reason: "max_tokens"` and no answer text at all. How is that possible?**

The cap can be used up before the answer begins. Whenever thinking is on, the Claude API's `max_tokens` covers thinking and tool calls as well as text. Thinking is the reasoning the model writes before and between its answers and tool calls, so a low cap can end a request before any answer is written. The model doesn't see the cap and can't pace itself to it. Two fixes go together. First, set `max_tokens` high enough that real answers don't reach it. Second, catch `stop_reason: "max_tokens"` in your code the way you would catch an error.